**A colleague says Anthropic's built-in injection detection makes our sandbox redundant for the browser use tool. True?**

No. Anthropic does supply two defenses for `browser_toolset_20260801`. The models that support the tool, such as `claude-opus-5-6` and `claude-haiku-5-5`, are trained to resist prompt injections (manipulative instructions placed in page content). On top of that, classifiers automatically scan what the browser sends back, such as page text or screenshots. When something looks like an injection, they steer the model to verify that the instruction really came from you before it acts.

Those layers add to your precautions and don't replace them. Keep the isolated container or virtual machine, the domain allowlist, the URL scheme check in your `navigate` handler, and human confirmation of consequential actions.